**Q: Profile instructions, project instructions, skills. How do I decide which one to use in Claude?**

Start from what you want to change and how far it should reach. Profile instructions, which is another name for Instructions for Claude, are for account-wide settings that affect all of your interactions with Claude. Project instructions are for guidance or context specific to one project, and they apply only to chats within it. Skills are for customizing how Claude formats and delivers its responses. Terminology you use everywhere would go in profile instructions, the background of one product launch in project instructions, and a preferred format for reports in a skill.